**Exercise set: predict the response to each user profile ID**

A user profile ID (prefix `uprof_`) names the end customer behind a request. State what happens in each case, then compare with the solution.

**1.** A Messages request to the Claude API sends `not-a-profile` in the `anthropic-user-profile-id` header.

*Solution.* The ID is malformed, so the request fails at once with a `400` of type `invalid_request_error`. Claude Platform on AWS, Claude Models on Google Cloud (Anthropic managed), and Microsoft Foundry deployments hosted on Anthropic also check the ID on every request and report a failure the same way.

**2.** A company creates a profile in its Claude API organization and sends that ID from its own organization on Claude Platform on AWS.

*Solution.* A `400` is possible even though the format is right and one company owns both sides. Outside Microsoft Foundry, a request and a profile from different organizations can fail the check. The Anthropic account team can have one organization share its profiles with the other.

**3.** A well-formed ID from an unrelated organization is sent while creating a message batch, in a workspace that has no profile attached.

*Solution.* The batch is created, since only the format is examined at that point. Every request in it later ends with an `errored` result containing an `invalid_request_error`. The format-only check does not apply when the workspace has a profile attached.

**4.** Profile A was attached to a workspace through `user_profile_id` in Update Workspace. One inference request through it carries profile B's valid ID, and another carries no ID.

*Solution.* Both are rejected, because only A's ID is accepted there. An attachment made with the same field in Create Workspace has the same effect.